NVIDIA OpenShell's network log is a buffer in the memory of the gateway, the local service that creates sandboxes, and it holds 2,000 lines per sandbox. It is lost when the gateway restarts or the sandbox is deleted, and stopping a sandbox drops the last half second. Filesystem denials are not logged. The README of the anthropics/claude-quickstarts OpenShell demo for Claude Managed Agents points to OpenShell's logging docs for durable export.